**Q: I'm new to prospecting. If no data tool like Apollo is hooked up, where does the Small Business plugin's lead-finder skill actually look for companies?**

Anthropic's lead-finder skill lists six general sources for web research. Industry association member directories come first, and the skill calls them usually the single best source. The others are state and county business registries and license lookups, chamber of commerce member lists, review platforms filtered by category and geography, LinkedIn company search, and local news covering expansions, openings, and awards. These apply across industries. The skill also keeps a separate table of more specific places to look for particular sectors, such as trades, healthcare and manufacturing.